**Are Claude Code mods limited to restyling things that are already on screen?**

I assumed a mod could only tweak the spinner or messages. Is there any blank space I can put my own interface in?

**Answer:** There is. Three render sites, the places where a Claude Code mod can draw, are empty until a mod fills them:

- `Pane`, a sidebar beside the transcript in a wide fullscreen terminal or a framed region above the prompt otherwise
- `AbovePrompt`, the band directly above the prompt input
- `BesidePrompt`, the space beside the prompt, which needs Claude Code v2.1.331 or later and, in the terminal, fullscreen rendering

You fill them from a `ui.render` hook filtered on the site's name. A mod can also place a row of its own in the transcript.